**Design note: lowering input cost for a Claude API support assistant**

*Situation.* The assistant is new, has no usage history, and sends a long policy manual in every prompt. Two cost levers apply, in order: prompt caching first, then input-token reduction.

*Caching.* With no past traffic to inspect, the team verifies caching through a cache probe, a disposable script in the assistant's own stack that repeats one representative request exactly and checks whether the repeat reads from the cache. The probe travels with the caching change so that any engineer can rerun the comparison of old and new code.

*Input tokens.* The guiding principle is progressive disclosure: the request carries what the task requires, and the model retrieves anything further when it needs it. For this assistant, that would mean moving the manual behind a tool or skill so sections are fetched on demand.

*Why the move is not automatic.* Techniques under progressive disclosure come with conditions in which they should be skipped. For a large reference document there are two:

- Most calls consult most of the document anyway. A document in the cached prefix is cheap.
- The eval shows misses on cases that depend on rules the model now has to go looking for.

*Decision.* Turn caching on and confirm it with the probe. Then look at how much of the manual a typical conversation uses. If usage is narrow, try on-demand retrieval as a single change against the eval, and keep or revert it according to the result.